**Q: I thought opening a GitHub issue was the only way to tell Anthropic about a Claude Code problem. Can I report one without leaving the terminal?**

You can, as long as you're able to start a Claude Code session. Type this slash command at the Claude Code prompt to report the problem:

```text
/feedback
```

Because `/feedback` runs inside Claude Code, it isn't an option when a session won't start. In that case, check https://github.com/anthropics/claude-code/issues for known issues or open a new one with your operating system, the install command you ran, and the full error output. Account problems, such as a subscription that isn't recognized, go to Anthropic support.